S&P Global's funding-digest skill, found in the anthropics/financial-services repository, has Claude identify trends in the funding data before it designs the one-page slide. The list covers total capital deployed in the period versus what is typical (if historical data is available), which sub-sectors are hottest by number of rounds and by capital, the round stage distribution between early-stage and late-stage deals, the most active investors across the digest, geographic concentration, and whether pre-money valuations are compressing or expanding.